Anthropic's release workflow for MCP tunnels in Claude Enterprise attaches signatures to three artifacts. One is the Helm chart. The other two are images: `tunnel-gateway`, which is the proxy, and `tunnel-client`. Producing those signatures is the workflow's part, and confirming them falls to the operator, since Helm, Argo CD and Docker don't check them. The check belongs ahead of each install and each upgrade, so it is repeated whenever a release is about to be deployed.